A developer who wants the newest model in a given Claude line has to match the line to its version number, because the numbers are not all the same. For Fable the latest version is 5.2, for both Opus and Sonnet it is 5.6, and for Haiku it is 5.5. Written out in full, the latest models on Claude Platform in those four lines are Claude Haiku 5.5, Claude Sonnet 5.6, Claude Opus 5.6 (`claude-opus-5-6`) and Claude Fable 5.2 (`claude-fable-5-2`).